`sandbox_egress_restricted` is an error code that the Claude API's Add Federation Rule Workspace endpoint (`POST /v1/organizations/federation_rules/{federation_rule_id}/workspaces`) can return. It comes with HTTP status 403 and appears in the response body as the value of `error.details.error_code`. The endpoint, which enables a workload identity federation rule for a workspace, can also return the general HTTP errors that any method can return.